**Decision guide: matching a planning question to a Vaisala Xweather tool**

Vaisala Xweather is a weather plugin in the Claude marketplace. According to its listing there, it is meant to back operational decisions with observed and forecast weather conditions. This guide sorts some of its tools by the subjects that their names indicate.

**When the question is about weather still to come,** there are four forecast tools to choose from. General weather points to `xweather_get_forecast_weather`, and air quality points to `xweather_get_forecast_airquality`. Hail has `xweather_get_forecast_hail_threats`, while the timing of precipitation has `xweather_get_forecast_precipitation_timing`.

**When the question is about tropical weather,** four tools apply. Systems that are active now match `xweather_get_current_active_tropical_systems`. Storms near a given place match `xweather_get_current_tropical_storms_near_location`. Detail on a cyclone matches `xweather_get_tropical_cyclone_detail`, and past cyclones match `xweather_get_historical_tropical_cyclones`.

**When the question is about roads,** the choice is between two road weather tools. They are `xweather_get_roadweather` and `xweather_get_roadweather_routes`, and the second adds `routes` to its name.

**When a map is wanted,** the plugin's map tool is `xweather_get_raster_maps`.